Eno Reyes, CTO and Co-Founder of Factory, described in Anthropic's case study the problem that led to the company's Droids, its AI systems for automating software development work. "As software is built and companies grow, organizational structure and engineering practices become inconsistent. It leads to bottlenecks and slowdowns," he said. Reyes added that no one tool or system could handle the ambiguity required to navigate the entire software lifecycle, especially one that scaled with the organization.